**From a result message to a typed object with Zod**

Reading fields such as `plan.feature_name` with full type safety takes two gates in the TypeScript Claude Agent SDK. The first picks out, among the messages that `query()` yields, a successful, error-free result carrying the agent's validated JSON in `structured_output`. The second runs that JSON through the Zod schema and continues only if `parsed.success` is true, at which point `parsed.data` is the typed object. The Zod method behind the second gate is `safeParse`.

```typescript
import { z } from "zod";
import { query } from "@anthropic-ai/claude-agent-sdk";

const FeaturePlan = z.object({ feature_name: z.string(), risks: z.array(z.string()) });
type FeaturePlan = z.infer<typeof FeaturePlan>;
const schema = z.toJSONSchema(FeaturePlan, { target: "draft-7" });

try {
  for await (const message of query({
    prompt: "Plan dark mode for a React app and list the risks.",
    options: { outputFormat: { type: "json_schema", schema: schema } }
  })) {
    if (message.type === "result" && message.subtype === "success" && !message.is_error && message.structured_output) {
      const parsed = FeaturePlan.safeParse(message.structured_output);
      if (parsed.success) {
        const plan: FeaturePlan = parsed.data;
        console.log(`Feature: ${plan.feature_name}`);
      }
    }
  }
} catch (error) {
  console.error(`Session ended with an error: ${error}`);
}
```